A birdwatching journal app links each field note to the ID of the message that started its agent job. The developer searches the creation response for that message, finds nothing, and suspects it was dropped.

It was stored. With Claude Managed Agents (beta), every event passed in `initial_events` when creating a session (an agent instance within an environment) is validated and persisted in list order, with a server-assigned ID, before the create response returns. The result is exactly as if the events had been posted to the send events endpoint immediately after creation. The response simply doesn't echo them.

To see them, the app lists the session's events. In the Python SDK:

```python
for event in client.beta.sessions.events.list(session.id):
    print(event.type)
```

Since persistence finishes before the create call returns, the app can make this list call straight away, with no waiting period.